**Q: I've used moving averages for years and figured chartkit's smoothing helper centers its window on each point. Is that what `rolling_mean` does in claude-tag-data-viz?**

No. In `chartkit`, the helper library that comes with the graphing skill of the claude-tag-data-viz plugin, `rolling_mean(values, w)` computes a trailing average. At the start of the series, early points average whatever exists so far. The skill also carries a specific warning about the approach you had in mind: do not center a rolling average on data that ends today. `rolling_mean` is one of three small data helpers in `chartkit`, next to `zero_fill_days` and `log_floor`, and the skill says to use them only when they fit.